**We rewrite earlier messages. Does preserved thinking care?**

*Our agent framework tidies up past turns before each Claude API request, and has done so for ages. Someone mentioned "preserved thinking" in review. I thought history was ours to modify however we liked.*

That assumption needs rechecking. Under preserved thinking, the Claude API checks some edits made to conversation history. An application whose code changes earlier turns may therefore need a preserved-thinking migration. Not every edit is checked, so list what your framework modifies and compare it with the edits that the Preserved Thinking documentation names. Those rewrites also have a separate latency cost: editing anything already sent can restart the prompt cache, which is a reason to move toward append-only history anyway.